**Questions and answers on platforms and purpose: StackQL MCP Server**

*Which platforms does the StackQL MCP Server plugin include binaries for?*
Three of them. Its listing in the Claude marketplace says that the bundle contains the darwin, linux and windows binaries.

*Does the bundle hold only one platform's build?*
No. The listing describes a "multiplatform bundle," a single package in which all three binaries travel together.

*Who decides which binary is used?*
The host does. In the listing's words, "the host selects via platform_overrides." That setting name, `platform_overrides`, is the mechanism given for picking among the darwin, linux and windows builds.

*What is the plugin for?*
Its listing presents it as an engine for cloud infrastructure with two functions, query and provisioning. The engine is described there as SQL-native.

*Is it limited to queries?*
Not by the listing's account, which names provisioning alongside querying in the phrase "query and provisioning engine."

*How is the engine made available?*
It is served over MCP, the Model Context Protocol. The listing gives `stackql mcp` as the command through which this happens.

*Which name goes with which job?*

| Identifier | Role in the StackQL MCP Server listing |
|---|---|
| `stackql mcp` | Command via which the engine is served over MCP |
| `platform_overrides` | Means by which the host selects a binary from the bundle |